A startup founder has a spreadsheet chat running on her laptop and wants to send investors a public link through a tunnel.

The setup guide of the assistant-ui × Claude Managed Agents quickstart (anthropics/claude-quickstarts) says not to do that with the demo as it stands. There is no authentication in it, and `npm run dev` passes `--hostname localhost`, so the dev server binds to localhost only.

Two additions have to come before any exposure to the public internet: real authentication, and per-user session scoping. For scoping, put a user id in the session's `metadata` and check it in `ownedSession()`. That function, in `lib/owned-session.ts`, is the gate that every session-touching route passes through. The check matters because the server's Anthropic credentials can see every session in the workspace.